**Troubleshooting: look-alike names in the Anthropic Python SDK's beta organization methods**

**Symptom: project analytics comes back with an item type you did not expect.**
Two methods end in `projects.list`, and they are not aliases. If you received `BetaAnalyticsSessionProjectActivity` items, you called `client.beta.organization.analytics.projects.list(**params)`, which is GET /v1/organizations/analytics/projects. To get `BetaAnalyticsProjectActivity` items, call `client.beta.organization.analytics.apps.chat.projects.list(**params)`, which is GET /v1/organizations/analytics/apps/chat/projects. Each wraps its items in a `SyncPageCursor`.

**Symptom: you wanted the user cost report but hold `BetaAnalyticsCostItem` values.**
That type comes from `client.beta.organization.analytics.cost.list(**params)`, the GET on /v1/organizations/analytics/cost. The user report is `client.beta.organization.analytics.user_cost_report.list(**params)` on /v1/organizations/analytics/user_cost_report, whose items are `BetaAnalyticsCostUsersItem`.

**Symptom: the same mix-up on the usage side.**
`BetaAnalyticsUsageItem` is the item type of `client.beta.organization.analytics.usage.list(**params)`, which requests /v1/organizations/analytics/usage. `BetaAnalyticsUsageUsersItem` belongs to `client.beta.organization.analytics.user_usage_report.list(**params)`, which requests /v1/organizations/analytics/user_usage_report. Checking the container will not reveal the error, because all four of these usage and cost calls return a `SyncReportPageCursor`. Check the item type.

**Symptom: your test stub never matches calls for spend limit increase requests.**
The stub's route was probably derived from the Python attribute chain. In the SDK the resource is `client.beta.organization.spend_limits.increase_requests`, but its HTTP path does not sit under /spend_limits. Register GET /v1/organizations/spend_limit_increase_requests for `list(**params)`, which returns `SyncPageCursor[BetaSpendLimitIncreaseRequest]`. Register GET /v1/organizations/spend_limit_increase_requests/{spend_limit_increase_request_id} for `retrieve(spend_limit_increase_request_id)`, which returns a single `BetaSpendLimitIncreaseRequest`.